A lab that wants Claude working beside its own data and compute, while still sending jobs out to SSH, SLURM or cloud compute, is describing how Claude Science operates. SSH here refers to remote access over secure shell, and SLURM is a cluster job scheduler. The two operating systems that Anthropic's product guide lists for the local Claude Science app are macOS and Linux.